**Why a command started asking or getting refused after November 16, 2026**

A shell command that once ran in Claude Code without a prompt, and later stopped to request approval or was denied when no person could reply, may reflect a change from release 2.1.326 (November 16, 2026). That version strengthened the Bash permission checks for some commands. Sandboxed commands were affected as well: more of them were made to ask or were turned down under the improved permission checks in Code Mode.